Nadia didn't write the Claude Code mod she uses to preview map tiles; she installed it from a colleague. Inside tmux it shows dimmed descriptions where tiles belong. She has verified everything on her side: Claude Code v2.1.310 or later, tmux 3.3 or later, a tmux pane rather than a popup, kitty 0.28 or later, both `focus-events` and `allow-passthrough` set to `on`, and no background session.

One tmux requirement is in the mod author's hands. For the `Image` element to draw a picture inside tmux, the mod has to pass it as `png` or `rgba` bytes. A `file` path produces the `alt` text instead.

Since the other requirements hold, Nadia's next step is to ask the author to check how the picture is passed. If it uses `source.file`, the author can switch to base64 in `source.png` or `source.rgba`.